A choir director wants the volunteer who maintains the group's website to stop making a fresh Zoom call for every online rehearsal. Rehearsals always begin at the same hour and last the same length of time.

According to the meeting lifecycle example in the Zoom plugin (partner-built/zoom-plugin in Anthropic's knowledge-work-plugins repository), a repeating meeting with a fixed time is created through the Zoom REST API with `type: 8`. It also takes a `start_time`, a `duration`, and a `recurrence` object, which defines the repeat schedule. The sample looks like this:

```javascript
const recurringMeeting = {
  topic: 'Weekly Team Sync',
  type: 8,  // Recurring with fixed time
  start_time: '2025-03-15T10:00:00Z',
  duration: 30,
  recurrence: {
    type: 2,  // Weekly
    repeat_interval: 1,
    weekly_days: '1,3,5',
    end_times: 20
  }
};
```

The volunteer changes the topic, time and schedule, then sends the object to the example's `createMeeting(accessToken, meetingData)` helper, which posts it to Zoom's meetings endpoint.